**Review comments on a firewall plan for a self-hosted Claude Managed Agents server**

A team that had obtained access to self-hosted Claude Managed Agents through its Anthropic account team drafted a server allowlist with two entries: the Claude API and the database. The reviewer's comments follow.

**Core entries.** The inference provider (here the Claude API, which answers model calls) and the database are correct. If the server fetches its model-call credential from a service, add that service. A cloud provider's model-listing service is needed only when the inference provider lists models on a separate service.

**MCP, OAuth and Git are missing.** Add the MCP servers and the Git hosts for session repositories that you allow, plus any OAuth authorization servers listed for workload authorization grants. Token endpoints named by those servers, and those refreshing `mcp_oauth` vault credentials, are contacted only when their hosts appear in `mcp.allowed_hostnames`.

**No entry is needed for web tools.** Where the inference provider offers web search and web fetch, it runs them, and the server adds no connection. They are off until enabled in the server's settings.

**Regular traffic to the Claude API is expected.** With the Claude API as provider, the server validates its credential on startup and every 60 seconds afterward, unless `health.check_interval` is changed. No inference runs, and the session, agent and environment ID headers are absent.

**Plan the egress gateway separately.** If you run it, it contacts its own listed hosts and sends them the credential values stored for them.

**Verify afterward.** List the hosts behind each destination, then scan the egress proxy or firewall log for anything else.